Every limiter that comes back from a default request for a Claude workspace's rate limits was stored on that workspace, because the Rate Limits API leaves inherited values out unless `include_inherited=true` is passed. The limiter object records this origin itself. After `type` (the limiter's name), `value` (the override) and `org_limit` (the organization's value), it has a fourth field that always reads `{"type": "workspace"}` in such a response. That field is `source`.